**A home-built tool that fails when chat and coding are both open**

Tomasz wrote a small note-indexing MCP server, a program that supplies tools to Claude, and registered it in `claude_desktop_config.json`. It always listens on port 8123 and writes a lock file at startup. It works in chat, but it fails once he also starts coding in the Claude Desktop app.

The likely cause is a second copy of his own server. Claude Desktop can run several copies of a `claude_desktop_config.json` server at the same time, for example one for chat and another for Cowork and the Code tab (Claude Code inside the app).

The fix belongs in the server: several copies must be able to run side by side. Four things call for this check: a fixed port, a lock file, a data file, and background sync. Tomasz's server has the first two.